Read-only mode is the Claude Tag switch that makes claude.ai and Slack turn down a defined set of manual configuration changes for as long as it's on. Rank doesn't override it: when the mode refuses a change, an organization owner is refused like anyone else. Other manual changes remain allowed. The related Claude Tag API is a beta feature that uses the beta header `experimental-claude-tag-2026-10-21`, and only Claude Enterprise organizations have access to it.